Check the server address and account identifier carefully when letting a Claude Managed Agents agent call an MCP server as itself, because neither can be edited later, and the same goes for `scope`. A correction means replacing the credential. The `https` address, matching the agent's declaration, goes in `mcp_server_url`. An identifier such as `acme-prod` goes in `aud_tenant`, which is optional and needed when the server demands it, usually with multiple accounts on one server. These fields sit beside `type` set to `wag`, the credential type for workload authorization grants, a by-request Claude API beta.